Five anchors organize the join when plant exports and connector data are merged in Claude for Manufacturing: part, production work order, sales order, lot and asset. The list of keys has one more entry, because supplier is keyed on as well, alongside part number, production work order, sales order, lot and asset. The skill that performs this join in Anthropic's plugin is named `data-consolidate`.